**Your save operation can't be called `write`**

Picture a tool that saves notes to your application's storage, defined for a Claude Managed Agents (beta) agent. Calling it `write` gets a 400 error, since a built-in agent tool already has that name. The same response follows for `bash`, `read`, `edit`, `glob`, `grep`, `web_fetch` and `web_search`. Trying `ant__write` or `mcp__write` fails too, because both prefixes are barred. A name such as `notes_write` avoids all three cases of the naming rule for new custom tools.